# Give up the effort setting or give up thinking off: a trade-off guide

Two Claude API errors arise when an effort setting (`output_config.effort`) conflicts with a request that has thinking turned off. Both are 400 `invalid_request_error` responses, and both present the same decision: keep thinking off and relax the effort setting, or use adaptive thinking. Adaptive thinking is requested by sending `"thinking": {"type": "adaptive"}` or by not sending `thinking` at all.

| Conflict | If thinking must stay off | If the effort setting matters more |
|---|---|---|
| `xhigh` or `max` effort on Claude Opus 5, Claude Sonnet 5.5 or Claude Haiku 5.5 | Reduce effort to `high` | Use adaptive thinking |
| A per-message effort change to a different level | Delete the change | Use adaptive thinking |

**Recognizing the first row.** The message is:

```text
output_config.effort '{level}' is not supported when thinking is disabled on this model. Use effort 'high' or below, or enable thinking.
```

On those three models, `high` is as far as effort goes without thinking. A team that chose `max` by habit can settle for `high`. A team that chose it on purpose should take the adaptive route.

**Recognizing the second row.** This message starts with `messages.{i}: output_config.effort '{level}' differs from the '{current}' in effect before it` and continues with "effort cannot change when thinking is disabled on this model". A per-message change sets a new effort level partway through a conversation. When a single level suits the whole exchange, removing the change is the smaller edit. When the application really does need effort to vary from message to message, adaptive thinking is the option to choose.